The unit tests pass on Samuel's machine, but he is a release engineer and wants to watch his modified code run on GitHub itself before he proposes it to anyone.

He has been editing his fork of Claude Code Action, the Claude Code action for GitHub pull requests and issues from anthropics/claude-code-action. When modifying the action, the contributing guide says to test in a real GitHub Actions workflow, and it describes two parts. Samuel creates a test repository, and in that repository's workflow he uses his own branch as the action source:

```yaml
uses: your-username/claude-code-action@your-branch
```

He replaces `your-username` with the GitHub account that holds his fork and `your-branch` with the branch that holds his changes. The workflow in the test repository then runs his version of the action.